**The `"tool_use"` stop reason**

A `stop_reason` of `"tool_use"` on a Claude API response means Claude has called a tool and has not answered yet. A program that sends only one request halts there. Getting the answer requires a loop that runs each call, returns the result and asks again, exiting on any other stop reason. In the Python sketch below, `send()` wraps `client.messages.create`:

```python
while True:
    response = send()
    messages.append({"role": "assistant", "content": response.content})
    if response.stop_reason != "tool_use":
        break
    # run each call and append the tool results as a user message
```